# Troubleshooting: something is missing after importing from claude.ai into Claude Desktop on 3P

Claude Desktop on 3P, the desktop app running on a third-party inference provider, has an import wizard that copies a user's Claude Enterprise history. These gaps after an import are expected.

**A chat mentions a file, but the file is gone.** A user's export never includes file contents, so project knowledge files and chat attachments don't come over. Only the messages that refer to the file remain. Find the originals and add them back to the project in Claude Desktop. The Primary Owner's organization export is the only export with file contents, and it omits Word, Excel, PowerPoint, and PDF files that Claude created.

**A colleague's project didn't appear.** The import covers only your own chats, projects, and project instructions. Ask the project's creator to import it.

**Project instructions aren't in effect.** You have to review and accept imported instructions first. Where a project of the same name already exists, choose "Merge into existing" or "Keep separate."

**An artifact has lost its earlier versions.** Only the final version arrives, as an output file, and a size limit applies. Files written with Claude's file-creation tool also arrive in final form only. Word, Excel, PowerPoint, and PDF files aren't in exports, so download them from the conversation.

**Cowork or Claude Code sessions are absent.** The Cowork & Code step copies sessions already on the computer, back as far as you choose, and leaves the originals in place. The step is unavailable when import is limited to specific organizations. Cloud sessions are never imported, so finish or download that work before the cutoff date, your last day of access to work in claude.ai.